Claude in Chrome draws on the same plan usage limits that cover Claude and Claude Code, because limits apply across interfaces. Its browser interactions take more compute than a regular chat with Claude, so the extension can be expected to consume more of the limit. Long-running workflows, in which a task continues for an extended period, may use still more of the allocation.